Requests first, profile second: that is the order for withdrawing a customer's eligibility mark on Claude Platform. A company that offers zero data retention (ZDR) to its own customers, called end customers, begins by no longer sending the affected customer's requests with ZDR. It has to do this itself, because clearing the mark won't. Only after that does it update the user profile, using the beta `platform-efs-attestation-2026-11-05`, and give the key `efs_edc_20261119` inside `policy_attestations` the value `null`.